A QA engineer named Olu is writing a mock server so the team can test its client offline. His mock answers the "describe yourself" request with a bare object of versions and capabilities, and the client rejects it.

The envelope is missing. In Model Context Protocol (MCP) version 2026-07-28, a successful reply to `server/discover` is a `DiscoverResultResponse`, which has `jsonrpc: "2.0"`, an `id`, and a `result` of type `DiscoverResult`. The versions and capabilities belong inside `result`. Olu changes his mock to return this shape, taken from the specification's example:

```json
{
  "jsonrpc": "2.0",
  "id": "discover-1",
  "result": {
    "resultType": "complete",
    "supportedVersions": ["2026-07-28"],
    "capabilities": {
      "tools": {},
      "resources": {}
    },
    "_meta": {
      "io.modelcontextprotocol/serverInfo": {
        "name": "ExampleServer",
        "version": "1.0.0"
      }
    },
    "ttlMs": 3600000,
    "cacheScope": "public"
  }
}
```